The older a self-hosted Claude Managed Agents deployment is, the more preparation its move to 0.20.0 takes. A team can go straight to 0.20.0 without stopping at each version, yet it still has to make the adjustments that every skipped version brought. Starting at 0.16.0 means working through what changed from 0.16.0, from 0.17.0 and from 0.18.0. Starting one release later, at 0.17.0, leaves only the 0.17.0 and 0.18.0 items. In other words, the per-release change lists add up and don't replace one another.